**I'm new to managing Claude Desktop. Is there a policy for how long tool approvals on scheduled tasks last, and one for the keep-awake option?**

Both arrived in Claude Desktop v2.7032.0 (2026-09-22) as MDM keys, the names you deploy through a plist or the registry. `mcpScheduledTaskApprovalLifetimeDays` is an integer that sets the scheduled-task tool approval lifetime, and `keepAwakeEnabled` is a boolean that controls whether keep awake is allowed. If you configure devices with a local file or bootstrap remote configuration instead of MDM, use the JSON equivalents `mcp.scheduledTaskApprovalLifetimeDays` and `workspace.keepAwakeEnabled`:

```json
{
  "mcp": {
    "scheduledTaskApprovalLifetimeDays": "<integer>"
  },
  "workspace": {
    "keepAwakeEnabled": "<boolean>"
  }
}
```

Replace the placeholders with a real integer and a real boolean.